**Claude 101**

Claude 101 is one of the "Start here" resources for Claude on Claude Academy. It teaches how to use Claude for everyday work. Coverage begins with a person's first conversation and effective prompting, then extends to four further topics: projects, artifacts, skills, and connected tools. It appears next to "Getting started with Claude" and "Intro to Projects" among the suggested starting points.